Two addresses appear in the AWS notes handed to a developer who has inherited a podcast transcript summarizer, and she can't tell which one her streaming code should match. The existing code calls `InvokeModel`, so it belongs to Amazon Bedrock's `bedrock-runtime` endpoint. That endpoint serves Claude models through two APIs, `InvokeModel` and `Converse`, and it uses AWS event-stream encoding.

The other address in her notes, `bedrock-mantle`, is a separate endpoint, known as Claude in Amazon Bedrock. It uses the Messages API at the path `/anthropic/v1/messages` and streams with SSE (server-sent events). If she keeps the summarizer on `bedrock-runtime`, her streaming code handles AWS event streams. For a model available on `bedrock-mantle`, she sends Messages API requests to that path and reads an SSE stream instead.